**Claude Platform on AWS and async compaction**

Claude Platform on AWS carries background compaction as a Messages API beta, letting a summary be prepared while the conversation moves ahead. The models it lists are:

- Claude Fable 5.2, Fable 5.1, Fable 5
- Claude Opus 5.6, Opus 5.5, Opus 5, Opus 4.8, Opus 4.7, Opus 4.6
- Claude Sonnet 5.6, Sonnet 5.5, Sonnet 5, Sonnet 4.6
- Claude Haiku 5.5

The Claude Mythos family has no entry for this feature on this platform.